**Where ultrareview findings go, and how they get lost**

An ultrareview in Claude Code is a research preview code review that runs in a cloud session for typically 5 to 15 minutes. Because the work happens remotely, receiving the results depends on what happens locally during that time.

In the normal interactive case, a developer runs `/code-review ultra` and carries on with other work or commands while the review proceeds as a background task. The verified findings then show up as a session notification. Each one names the file location and explains the problem, so the developer can ask Claude for the fix.

Ending the session early affects posting. A developer who chose to post the findings to the pull request must keep the session open until the review is done, since Claude Code posts nothing when the session ends first.

Changing accounts breaks the link to the review. After a sign-in to a different Claude account or organization, Claude reports that the session wasn't found, the same report it gives for a deleted cloud session. The review may still finish under the launching account. While it is running, signing in as that account again and resuming with `claude --resume` re-attaches it. A cloud session stopped or archived on claude.ai before completion produces a different report: Claude says the review was stopped.

The `claude ultrareview` subcommand, used in scripts, doesn't pick up an earlier review when rerun. If it exits before the findings arrive, they never reach the terminal, even though the cloud review may continue. Rerunning begins a new review that takes a free run or bills as usage credits.